Each of Anthropic's client SDKs for the Claude API, whichever language it targets, provides interfaces that are idiomatic for that language along with type safety. Four capabilities are built in as well: streaming, retries, error handling, and OpenTelemetry tracing. This holds across Python, TypeScript, C#, Go, Java, PHP, Ruby, and the beta Rust SDK.